# SEP-1319: a Model Context Protocol change that reorganized the specification only

SEP-1319, titled "Decouple Request Payload from RPC Methods Definition", is a Standards Track proposal for the Model Context Protocol (MCP). It was created on 2025-08-08 and has the status Final. Its principle is that every data structure used as the `params` or `result` of an RPC (remote procedure call) method gets its own standalone, named schema, and the method definition refers to that schema.

The earlier style nested the payload inside the method definition, as this TypeScript shows:

```ts
export interface CallToolRequest extends Request {
  method: "tools/call";
  params: {
    name: string;
    arguments?: { [key: string]: unknown };
  };
}
```

The decoupled style lifts the payload out and gives it a name:

```ts
export interface CallToolRequestParams extends RequestParams {
  name: string;
  arguments?: { [key: string]: unknown };
}

export interface CallToolRequest extends Request {
  method: "tools/call";
  params: CallToolRequestParams;
}
```

The thing being edited here is the specification document. SEP-1319 refactors how MCP is written down, and it makes no change to how the protocol behaves. The on-the-wire format, meaning the JSON that clients and servers actually send each other, is left exactly as it was. In both versions above, a `tools/call` request carries a `params` object with a `name` and an optional `arguments`.

For that reason SEP-1319 is classed as a non-breaking change for existing MCP implementations. A new interface name such as `CallToolRequestParams` is a label inside the specification, and it does not alter the messages.

One caution applies when studying it. As a Final proposal, SEP-1319 is kept as a historical record of the design as accepted, and it does not reflect later protocol changes. The current MCP specification and its changelog hold the authoritative requirements.